**Questions and answers: Claude SMB Tour feedback and the Claude SMB Trainer Program**

The answers draw on the September 10, 2026 article by Lina Ochman, Anthropic's Head of U.S. SMB, about the Claude SMB Tour of free workshops for small business owners.

**What did attendees like most?**
Across 635 exit surveys, the guided build session was named as a highlight more than anything else. Second was hearing how fellow owners had handled the same problem.

**What did they ask for?**
The most common request was more guided building, and nearly two-thirds wanted hands-on help implementing AI once the workshop ended. A shared repository of peer use cases was requested more often than any product feature.

**What did Ochman conclude about teaching?**
She concluded that a small business owner learns best from another owner who is applying AI to similar challenges.

**Did anyone go on to train their own staff?**
Carrie Rollwagen, an SVP at the 35-person web firm Infomedia, built a two-hour internal Claude training following the Birmingham workshop. When the article appeared, it had filled four times and had moved staff out of administrative work and into creative roles, with no reduction in the team.

**What is the Claude SMB Trainer Program?**
It is an Anthropic initiative to bring Claude workshops to small and medium-sized business communities across the United States. Anthropic launched it because owners on the tour lacked the resources and community to adopt AI at scale.

**How was it set to begin?**
Two sessions, in San Francisco and New York City, were to kick it off. They would equip community and AI partner organizations to offer hands-on learning and to teach best practices in AI fluency, the ability to understand and use AI well, inspired by Anthropic's SMB-focused course.